**Questions and answers about the Socket plugin and its depscore tool**

*What is Socket, and where is it listed?*
Socket is an MCP server for scanning dependencies, the outside packages that a software project uses. It appears as a plugin in the Claude marketplace at claude.com/marketplace/plugins/socket, where the page offers an "Add to Claude" link.

*What does MCP mean here?*
MCP is the Model Context Protocol. The Socket server is built on this protocol, and it puts real-time scanning of dependencies directly into Claude.

*How many tools does the plugin list?*
One. The Tools part of the Socket listing contains a single name, `depscore`.

*What comes back from a scan?*
According to the listing, a single command is enough for Claude to return detailed security scores. The scale runs from 0 to 100, and the scores cover what the listing calls "five critical dimensions." The listing does not name those five dimensions one by one.

*What are the scores for?*
Their stated purpose is to help users make informed decisions and to avoid risky dependencies before those packages reach production. The listing opens with a short statement of the same aim: "Secure your code by default."